**Comparison: the fixed workbook and the variable report page**

Besides its chat summary, the report-builder skill in Anthropic's Small Business plugin has Claude produce an XLSX workbook and a report page. The workbook keeps one layout, while the page changes with the owner's stored output preference.

| | XLSX workbook | Report page |
|---|---|---|
| Format | Always XLSX | HTML visual artifact, DOCX, markdown, Notion page or Canva Doc |
| How it is made | With a script, not by hand | Rendered, written as a file, or created via a connector |
| Depends on preference | No | Yes |

The workbook opens on a summary tab. One tab per metric group follows, and the last tab holds the raw pulled data so that the owner can check the math.

The page varies as follows. A docx or md preference yields the same content as a DOCX or markdown file. A notion preference yields a Notion page made via the connector, at a named destination and never overwriting. A canva preference yields a Canva Doc made via the Canva connector, as a new design each run that is named with the date and has its tables turned into lists. When Notion or Canva is not connected, Claude falls back to the visual artifact and states that reason. The XLSX ships alongside in these cases too.

Owners whose preference is "Best for skill" receive the HTML visual artifact. The skill's rationale is that people read a report on screen and compare it week to week.

One rule holds whatever the format: Claude is told never to invent a number. A data source that returned nothing is marked "n/a" and named, because a plausible guess in a report forwarded to the owner's bank is a serious failure.